A crypto organization that needs accounting rules for its ERP (enterprise resource planning) system can have Claude Code propose a layered set of inventory, behavioral and fee/gain-loss rules matched to its cost basis mode. The proposal draws on wallets, chart of accounts, existing rules and transaction profiles retrieved via the TRES MCP (Model Context Protocol), and approval comes before `upsertRule` applies it. In the TRES Finance plugin, this guided process is the `tres-erp-rule-suggestions` skill.